**Avoiding repeated explanations and custom agents**

Complex multi-step workflows can mean explaining the same thing to Claude again and again, or building a custom agent. Anthropic's guide "How to create Skills" says a Skill, a set of custom instructions in a SKILL.md file, can handle these workflows instead, while also capturing institutional knowledge and making outputs standard. Two routes lead to a finished skill: writing it by hand, or starting from a template and adapting it. The second is the one Anthropic suggests, and the template is its skill creator template.